**Diagnostic path: a project session you expected isn't in the remote list**

Work through these checks when `GET /v1/compliance/apps/sessions/remote` in the Compliance API (Claude Enterprise only, with coverage of some products in beta) lacks a session from a project in the new projects experience.

**1. Are you matching on the right fields?** The sessions behind a project's conversation and threads have `product_surface` `claude_projects`, the project's ID in `claude_project_id`, and `agent_id` `null`. `user` names the project's owner. One conversation or thread can span several sessions.

**2. Did you look up the project in a transcript response?** There, `claude_project_id` is always `null`, so use the list endpoint. An empty `tags` object doesn't prove membership either: `{}` can come from being in a project, but also from having no tags, a customer-managed encryption key, or an organization that isn't eligible for tags.

**3. Was `project_ids[]` set?** Without that project filter, two groups are left out. One is sessions that started before the Compliance API covered these projects for your organization, which the filter lists. The other is runs of the project's Claude Code scheduled tasks that have a session to themselves.

**4. When did the session start?** Anything before November 13, 2026 can be missing from filtered and unfiltered results alike.

**5. What started it?** If one of the project's sessions started it for a user, the filter won't return it and the project's `chats_count` won't include it. Threads on a user's machine are the exception.

**6. Were you expecting to join a local record?** A thread that runs on a user's machine can also come back from the local session endpoints. The two records share no linking field.